A cache breakpoint is a marker in a Claude request, set with a `cache_control` field, that marks content for prompt caching. One request can contain multiple cache breakpoints. The Claude Academy course "Claude with Google Cloud's Vertex AI" gives the caching order as a fixed sequence:

1. Tool schemas
2. System prompt
3. Message history

Tool schemas therefore come first in the order, and the message history comes last.